Every 29 minutes, by default, Claude Code refreshes the tokens for its OpenTelemetry export by executing your header-generating script again. The script is the one configured as `otelHeadersHelper` in `.claude/settings.json`, and its headers are used for exports over `http/json` or `http/protobuf` but not `grpc`. When that schedule doesn't fit your tokens, pick another interval by setting the environment variable `CLAUDE_CODE_OTEL_HEADERS_HELPER_DEBOUNCE_MS`.